Access Transparency and customer-managed encryption keys (CMEK) are linked on Claude Platform on AWS. Attaching an AWS KMS key to a workspace enables Access Transparency for that workspace, unless it is already on. You can't turn Access Transparency off. Anthropic's approval of your organization for Access Transparency is also a prerequisite, along with having the Compliance API on, and without them Anthropic can refuse to attach the key.